**An email to the administrator of our AWS organization policies**

Subject: Policy exception for Anthropic access to our EFS bucket

Hi Priya,

We're setting up customer-owned storage for Enterprise Frontier Safeguards (EFS), an Anthropic feature in beta. It keeps a workspace's Sealed Safety Data in an Amazon S3 bucket in our own AWS account. You asked how small the organization policy exception could be.

The calls that a narrower exception must allow are `sts:AssumeRole` and `sts:SetSourceIdentity`. They come from IAM roles in Anthropic's AWS account named `anthropic-storage-broker-…` or `anthropic-review-broker-…`. Their only targets are the roles that the setup creates in the account holding the bucket, and the setup files let Anthropic's callers do nothing else. After that, the S3 and KMS work runs as those setup roles, which are principals in our account.

Their use of the key is also bounded. Every KMS permission is tied to the key created for this bucket. `kms:GenerateDataKey` and `kms:Decrypt` carry a `kms:ViaService` condition for S3 in the bucket's region, so the roles can't encrypt or decrypt through direct calls to AWS KMS.

Two cautions apply if you choose the narrower exception:

- Allowing those two calls should be enough, but the account-wide exception is the only one with which Anthropic has seen **Test setup**, the Claude Console's check, pass.
- **Test setup** never tries the `review` role. A pass would leave open whether your exception covers the `anthropic-review-broker-` roles, so please confirm that prefix in the policy text itself.

Tell me which way you'd like to go, and I'll run the test afterward.

Thanks,
Daniel